# Decision guide: which self-hosted runner problem do you have?

Three symptoms in a Claude Code self-hosted environment point to three different investigations. Self-hosted environments, in public beta on Team and Enterprise plans, run Claude Code cloud sessions on runner processes that you operate.

**Nothing picks up work.** Check whether your supervisor is in a restart cycle. On the **Cloud environments** page (claude.ai/admin-settings/cloud-environments), open the environment, select **Activity**, and then the **Runners** view. If fresh runners keep showing up and none takes a session, the supervisor is restarting the runner. After several exits in a row right after startup, hold off on another restart. Inspect the final `[runner:fatal]` or `error:` line for the reason, then what the service's environment can reach, and then the environment secret. The runner's doctor subcommand offers guided diagnosis on the host.

**A runner takes the session, but Claude stays silent on the first message.** Ask whether the runners reach `api.anthropic.com` through a proxy. If so, the proxy may be responsible. Messages travel to a session over one streaming response that remains open, and a proxy that buffers it or cuts it off before relaying anything stops the first message. Success on the session's other requests doesn't clear the proxy, since those requests still work in this failure.

**Claude answers, but an auto mode session asks for approval or has actions denied.** The server-side classifier review may not be reaching the session. Going without it can also cause a fallback to classifier requests that some accounts are billed for. Run a test session and search the runner's log for `auto mode server check`, which needs Claude Code v2.1.341 or later on the runner and in the session.